**Degrading gracefully on mobile Safari and lower-end devices**

Mobile Safari and lower-end devices are where a Zoom Video SDK for Web app may find that multiple videos are unsupported. Graceful degradation in that situation is one of the rendering best practices in the Zoom plugin for Claude. After joining a session and getting the media stream, an app can detect the condition like this:

```javascript
// Check if gallery view is possible
const multipleVideosSupported = stream.isSupportMultipleVideos();
```

The signal to degrade is a false value from `isSupportMultipleVideos()`.